After ticking a single checkbox in the project's audit log settings, a community radio station's developer expected a record of every Claude call made by the show-notes generator. Some calls appear and others don't.

The station uses Claude Models on Google Cloud (Anthropic managed), the Anthropic-run Claude API reached through a Google Cloud project. In Cloud Audit Logs, Data Access logs cover most of its routes: messages, batches, files, skills, models, and Claude Managed Agents resources such as credential vaults. These logs are off by default, and different routes are recorded under different Data Access log types, so enabling one type can leave gaps.

The fix is in the same audit log settings. Turn on Data Access logs for the `claude.googleapis.com` service and select all of the Data Access log types.